An engineering director notices that her teams now ship far more code than a year ago, much of it written by AI coding tools, and she worries that most of it reaches deployment without anyone reviewing it, testing it or checking it against company standards.

That gap is the one Qodo, an Anthropic customer, set out to close. Qodo uses Claude not just to generate code but to automatically review, test and validate that all code meets production requirements, whether a human or an AI wrote it. The reasoning in Anthropic's customer story on Qodo is that AI tools made writing code much faster while most AI-generated code wasn't being properly checked before deployment, so Qodo applies Claude to the checking as well as the writing.